The interaction boundary in the Claude Security plugin's Early Reachability Audit concerns code that runs when attacker-controlled input is received, with no action by the victim; such code is 0-click. In a network daemon every remote path is 0-click, so the boundary does its distinguishing work in client and agent software. There, message receipt, auto-decoded media, previews and background sync can run parsers without the victim opening anything.